A construction firm tidies up after each finished building by deleting that job's Claude project with a script. When a delete returns 503, the script marks the project "untouched" in a spreadsheet. That label can be wrong.

For project and file deletes in the new projects experience, the Compliance API's 503 has to be read through `error.details.error_code`. With no error code, the outcome is uncertain: the delete might have run in part or in full. The script should record the state as unknown and retry as it would after a timeout.

Two codes mark a different case. One is `deletion_not_run`, arriving with the header `x-should-retry: false`, and the other is `organization_data_location_unknown`. Both are exceptions to the ordinary rule of retrying a 503 with exponential backoff, so the script should keep them out of that loop.